**Q: Every quarter I ask an admin to screenshot our session-duration and SSO settings from the Console so I can compare them with our baseline document. Is there a less manual way?**

Yes. The Compliance API's effective organization settings endpoint returns the enforced settings for a linked organization, and using it takes no administrator Console access. It is suited to attesting that these controls match your documented baseline:

- retention windows
- content redaction
- single sign-on enforcement
- the IP allowlist
- session-duration controls

Call `GET /v1/compliance/organizations/{org_uuid}/settings` with a Compliance Access Key that has `read:compliance_org_data`, then compare the returned rows with your document. One caution for the comparison: a row that is absent means the organization's administrators cannot control that setting, so don't record it as "off".